A gardening app uploads planting guides with `client.Files.Upload()` in Go. Guides read from disk go out with sensible names, while guides assembled in memory are sent with no name at all.

The difference lies in the reader. The Anthropic Go SDK accepts an `io.Reader` for an upload and leaves the file name of the multipart form part empty unless that reader has a `Filename()` or `Name()` method. A file returned by `os.Open()` has `Name()`, and the SDK keeps the portion of its path that follows the last `/`. Opening `/data/guides/tomatoes.json` therefore sends the name `tomatoes.json`, with the directories left off.

For the in-memory guides, the developer can define a reader type with one of those two methods, or wrap the reader as `anthropic.File(reader, "basil.json", "application/json")`, whose arguments are the reader, the file name and the content type.